**Design note: eval for a debugging agent with search and escalation on the Claude API**

This note records design choices for evaluating an agent, built on the Claude API, that investigates bug reports. The agent can search, call tools and escalate to a person.

**Prompts carry the symptom only.** A case might say, "Checkout fails whenever I apply a discount code." It omits the log line, the failing test name and the file, because a user would not plausibly supply them and the agent is expected to fetch them. Handing them over would turn a test of finding clues into a test of reading them.

**Every behaviour is tested in both directions.** Cases where the agent should search are paired with cases where it should not. Without the second group, an agent that searches every time earns a perfect score, and optimisation against the eval becomes one-sided. The pairing also applies to tool use, escalation and refusals.

**Yes-or-no decisions are reported as classification.** The escalation decision has positive cases, where escalation is right, and negative cases, where it is not. The report therefore gives three metrics in preference to accuracy alone:

- Precision is the fraction of escalations that were warranted.
- Recall is the fraction of warranted escalations that happened.
- Specificity is the fraction of negative cases that were correctly not escalated.

**The label distribution is checked.** Next to each model score, the report shows the majority-class baseline, which is what a system would score by always choosing the most frequent label. A reader can then see how much of a score comes from skewed labels.